**Q: My setup script for a Claude Code on the web cloud environment has to pull packages from our company's own registry. How does a command in the script use the environment's network secrets?**

Put `with-network-secrets` before the command. Claude Code 2.1.353 (December 18, 2026) added it for cloud environment setup scripts in Claude Code on the web:

```bash
with-network-secrets <command>
```

Replace `<command>` with the command that you want to run, such as the one that installs your packages. That command can then use the environment's network secrets. Reaching a company's own registry, as in your case, is an example of what the prefix was added for.